**Q: Audit script. Claude workspace rate limits, Rate Limits API. Most direct way to flag values someone actually set on the workspace?**

Read `source` on each limit. A limit with `{"type": "workspace"}` is an override stored on the workspace. A limit with `{"type": "organization"}` is inherited, and its `value` equals `org_limit`, the organization-level value for that limiter. Inherited limits appear only when you list with `include_inherited=true`. These two items from a `limits` array show an override first and an inherited value second:

```json
[
  { "type": "input_tokens_per_minute", "value": 500000, "org_limit": 10000000, "source": { "type": "workspace" } },
  { "type": "output_tokens_per_minute", "value": 800000, "org_limit": 800000, "source": { "type": "organization" } }
]
```

Your script should flag the items whose `source.type` is `workspace`.